Claude sometimes opens a website already signed in, with no approval request. The reason is that a browser session is separate from the stored password and can last until the site ends it or somebody signs out. Up to seven days after last use is the limit in the cloud browser for Claude and Claude Duet, where Claude Duet carries the session across chats and tasks. On a Mac, Claude for Mac's built-in browser can keep the session for later sessions on the same computer. These rules accompany saved logins, the beta feature gradually reaching US Pro, Max, and Ultra plans.